A mobile developer at a language school sees that Zoom offers two kits, the Video SDK and the Meeting SDK. Her task is to show the school's regular Zoom classes inside its app, and because the classes are on video, she is about to pick the one with that word in its name.

The `/build-zoom-meeting-app` skill in the partner-built Zoom plugin for Claude lists this choice among its common mistakes: "Using Video SDK for normal Zoom meeting embeds." According to the skill, a user who needs actual Zoom meetings should be routed to the Meeting SDK.

To catch the error early, the skill has Claude open by confirming whether the user wants a Zoom meeting or a custom video session. The school's classes are ordinary Zoom meetings, so the developer's embed belongs on the Meeting SDK.